A user of Anthropic's `product-legal` plugin who types "what could go wrong with" followed by a feature, asks for a "risk assessment for [feature]", or says "deep dive on this risk" is making the kind of request that one particular skill is designed to answer. That skill is also meant to run without such a phrase, in the case where the launch-review skill has flagged an issue as novel. In the `claude-for-legal` repository it is called feature-risk-assessment.